`stream` is set to `False` in the deployed version of Anthropic's Python ticket classifier, which calls Claude Haiku 5.5 through the Claude API:

```python
message = client.messages.create(
    model="claude-haiku-5-5",
    max_tokens=2048,
    output_config={"effort": "low"},
    messages=[{"role": "user", "content": classification_prompt}],
    stream=False,
)
```

The reason lies in what happens next. The code pulls the summary and the intent out of the full reply in one go, so the example leaves streaming off.